**The JSON verdict body of Inference hooks**

The verdict body is the JSON that an AI security server returns, with HTTP 200, to tell Anthropic whether a governed request may continue. Inference hooks are available only to Claude Enterprise organizations. `action` is the sole required field. The permitting form is `{"action": "allow"}`, and a blocking form with both optional fields looks like this:

```json
{
  "action": "deny",
  "deny_reason": "This prompt appears to contain customer payment card data, which your organization's policy does not allow.",
  "reference_id": "scan_01HXPT4R9V"
}
```